An integration that reads denied file accesses from the Compliance API activity feed will never find the file's display name in those records, since it is intentionally omitted. The `claude_file_access_failed` activity still lists a field that looks as if it should hold the name, `filename`, but it is marked deprecated with a "DO NOT USE" warning and comes back empty every time. Code that processes Claude.ai access denials should not depend on it.